**Being asked about the same website again and again**

Marta is a travel writer who has Claude read page after page from one tourism board's site, and she keeps approving fetches one at a time. The web-fetch permission prompt in Claude Desktop, which asks before Claude retrieves a web page, offers a broader choice. Version 1.21459.0 (2026-07-14) changed that prompt to default to "Allow all for this website" when that grant is available. When it isn't available, "Allow once" stayed the default.

The keyboard is the catch. Pressing Enter always answers "Allow once", even when the site-wide option is the default. If Marta dismisses each prompt with Enter, she grants only a single fetch. To cover the whole tourism site, she has to choose "Allow all for this website" itself rather than press Enter.